**`plugin_name_taken` and related error types in Anthropic Python SDK 2.21.0**

`plugin_name_taken`, `registration_pending`, `scan_failed`, `scan_pending`, `skill_name_taken` and `unsupported_charset` each have errors and details types in the Anthropic Python SDK. In version 2.21.0 (2026-12-14) those types lost their Beta prefix and moved out of the beta namespace, a change that affects beta callers. The release also removed the `organization_member` variant from the target of a plugin installation setting.